The open items table of the Claude for Manufacturing Quality Register lists the nonconformance reports (NCRs) that are still open. Rows with customer-escape clocks come first, with the soonest deadline at the top, and the remaining rows are sorted by age. It has nine columns: NCR, part, lot, status, 8D step, owner, due, escape clock and age in days. NCR, part and lot numbers are set in mono (monospaced type). Where nobody has assigned an owner, the cell reads "unassigned" and is never left blank.